**Turning "good value stocks" into a real screen**

Tomás invests his own savings and wants a shortlist of underpriced companies to research. He asks Claude, "Find me good value stocks," which is a poor prompt because it never says what he counts as good value.

A screening prompt works better when it spells out the thresholds:

```
Find companies with P/E below 15, positive free cash flow, and revenue growth above 5%
```

Here P/E is the price-to-earnings ratio. With specific criteria like these, Claude identifies companies that match his investment philosophy and screening parameters. Such precision is particularly important when building screens or identifying investment candidates, which is exactly the job Tomás has in mind.